**I set `strict: false` in my marketplace entry thinking it would be more lenient, and now the Claude Code plugin won't load. What happened?**

You likely hit this error:

```text
Plugin <name> has conflicting manifests: both plugin.json and marketplace entry specify components.
```

It occurs when three things are true together: the plugin has its own `plugin.json`, its marketplace entry sets `strict: false`, and that entry also declares any of `commands`, `agents`, `skills`, `hooks`, `outputStyles`, or `themes`.

Two fixes are available. Remove those component fields from the marketplace entry, or set `strict: true` in the entry. With `strict: true`, Claude Code appends the entry's components to those in `plugin.json`.